**Bids that ignore the requested format**

When a supplier answers without following the response format that the package asked for, the buyer needs to know what is absent and needs a way to get it. The comparison in the `supplier-quote-request` skill covers both: the bid appears with the contents of its `fields_missing` list, and a request asking the supplier to restate is drafted. Anthropic's claude-for-manufacturing supplier-bid contract prescribes this for any bid whose record reads `conformance: off_format`.